A build engineer maintains a large C++ monorepo whose test suite makes laptops struggle. She copied the suggested per-session values for a Claude Code self-hosted runner, 4 GiB of memory with 2 CPUs requested and 4 as the limit, and wonders whether they are enough. Self-hosted environments, in public beta on Team and Enterprise plans, run Claude Code cloud sessions on runners inside an organization's network.

Measuring answers her question. Builds and tests are usually the biggest and most variable share of a session's load. She should run a representative build of the repository and record its peak CPU and peak memory. The Claude Code process needs room on top of that peak, so any starting value that leaves none has to go up. If her build alone peaks at 4 GiB, for example, the 4 GiB memory value is too low.